# Caching and paging list results in MCP 2026-07-28

A Model Context Protocol (MCP) client often asks a server for the same lists many times. The 2026-07-28 revision of the specification made three changes that affect how a client stores and walks through those lists.

The first change was a new interface, `CacheableResult` (SEP-2549). Six methods return results that must carry its two fields: `server/discover`, `tools/list`, `prompts/list`, `resources/list`, `resources/read` and `resources/templates/list`. The field `ttlMs` is a freshness hint measured in milliseconds, and a client can use it to keep a response and poll less often. The field `cacheScope` takes the value `"public"` or `"private"` and governs whether shared intermediaries may cache the response. The two fields work alongside the `listChanged` notifications that already existed and do not replace them. The caching part of a result looks like this, with an example value of one minute:

```json
{
  "ttlMs": 60000,
  "cacheScope": "public"
}
```

The second change concerned ordering. Servers SHOULD return the tools in `tools/list` in a deterministic order. A stable order makes client-side caching possible, and it improves the hit rate of LLM prompt caches. The keyword is SHOULD, so this is a recommendation, whereas `ttlMs` and `cacheScope` are required.

The third change was a clarification about pagination, in which a server hands out a cursor that marks a position in a long list. An empty string is a valid cursor, and clients MUST NOT read it as the end of the results. A client that stopped there could cache an incomplete list.